**Q: In Anthropic's email-agent demo, my one-click action either works or it doesn't. Can the handler just return `true` or `false`?**

No. The action-creator skill in the email-agent demo (part of Anthropic's claude-agent-sdk-demos repository) says an action's `handler` function must always return an `ActionResult` object. Two fields are required: `success`, a boolean, and `message`, a human-readable string. Three more are optional: `data` carries structured data, `suggestedActions` holds follow-up actions, and `refreshInbox` refreshes the inbox.

```typescript
return {
  success: true,                          // Required: boolean
  message: "Human-readable result",       // Required: string
  data: { key: "value" },                // Optional: structured data
  suggestedActions: [],                   // Optional: follow-up actions
  refreshInbox: true                      // Optional: refresh inbox
};
```

Your boolean belongs in `success`, and it needs a `message` beside it.